**Troubleshooting: the Claude API returns 401 to a C# application**

*Symptom.* A .NET program built on the Anthropic C# SDK creates an `AnthropicClient`, sends a request, and the API answers with a 401 error.

*A known cause.* The API requires a credential and returns 401 when the client has none. Neither `ApiKey` nor `AuthToken` has a default value, so a client created with `new()` must get its credential from somewhere else.

*Checks.*

1. Look at the environment of the running process. `ANTHROPIC_API_KEY` feeds the `ApiKey` property and `ANTHROPIC_AUTH_TOKEN` feeds `AuthToken`.
2. See whether a CLI sign-in or Workload Identity Federation is meant to supply the credential. The client can pick one up from either, and in that case leaving both properties unset is fine.
3. If you supply the credential yourself, match the kind to the property. A Developer API key belongs in `ApiKey`. An access token, for example one issued through federation, belongs in `AuthToken`.

```csharp
using Anthropic;

AnthropicClient client = new() { ApiKey = "my-anthropic-api-key" };
```

4. Confirm where requests are going. `BaseUrl`, or the variable `ANTHROPIC_BASE_URL`, falls back to `"https://api.anthropic.com"` when nothing overrides it.

*A related requirement.* Having a key is not always the whole setup. When the key is a personal or service account key whose scope is the organization, the request also has to identify a workspace. Put the workspace ID in the `anthropic-workspace-id` request header.